# How to turn on the MCP events beta in Claude Code

MCP events are a beta feature of Claude Code that lets it subscribe to events from Model Context Protocol (MCP) servers that offer them. The feature is opt-in, so you have to enable it yourself. These steps cover eligibility, activation and reporting problems.

1. **Confirm your plan.** The opt-in beta is offered on the Pro, Max and Ultra plans.

2. **Confirm your version.** You need Claude Code v2.1.345 or later.

3. **Work in a local terminal.** Anthropic's instructions for trying the beta say to start Claude Code in a local terminal.

4. **Start Claude Code with the environment variable set.** The variable and its value are:

```
CLAUDE_CODE_EXPERIMENTAL_MCP_EVENTS=1
```

   Launching Claude Code with this variable is how you opt in.

5. **Send feedback through GitHub.** If something breaks, or if you see a way it could work better, Anthropic asks you to open an issue on GitHub.

Keep one warning in mind while you experiment: Anthropic says the beta may change as it learns from user feedback. The behavior you see when you first enable MCP events is therefore not guaranteed to stay the same. The feedback request covers two kinds of report, outright failures and suggestions for improvement, and both go to the same place, a GitHub issue.